A computer use integration on the Claude API that needed the `left_mouse_down` and `left_mouse_up` commands, or `hold_key`, `triple_click`, `wait` or `scroll`, got them in an update on February 24, 2025. Using them meant sending the beta header `computer-use-2025-01-24`, because the updated tool required it. The tool version that introduced these command options was `computer_20250124`.